A QA engineer's test prints only the agent's final answer. The answer looks fine, but he can't tell whether the main agent handed the job to the specialist helper or simply answered on its own.

In the Claude Agent SDK, Claude invokes subagents (separate agent instances for focused subtasks) through the Agent tool. To detect an invocation, check the messages streamed from `query()` for `tool_use` blocks whose `name` is `"Agent"`. The block's input field `subagent_type` tells which subagent was invoked. Before Claude Code v2.1.63 these blocks used the name `"Task"`, so this TypeScript check, placed inside the loop over messages, accepts both:

```typescript
const msg = message as any;
for (const block of msg.message?.content ?? []) {
  if (block.type === "tool_use" && (block.name === "Task" || block.name === "Agent")) {
    console.log(`Subagent invoked: ${block.input.subagent_type}`);
  }
}
```